**Worked example: getting config.json into a Zoom Meeting SDK app on Windows**

Suppose a developer builds an x64 app called `YourApp` with CMake, following the Meeting SDK Windows reference of the partner-built Zoom plugin in Anthropic's knowledge-work-plugins repository.

The work begins with the two required libraries, installed through the vcpkg package manager: `.\vcpkg install jsoncpp:x64-windows` and `.\vcpkg install curl:x64-windows`. An x86 build would use `x86-windows` in both commands. The jsoncpp library is the one that parses the configuration.

Next comes the file itself. The config.json format has five fields, all strings, shown here with the reference's sample values:

```json
{
  "sdk_jwt": "eyJhbGciOiJIUzI1NiIsInR5cCI6IkpXVCJ9...",
  "meeting_number": "1234567890",
  "passcode": "abc123",
  "video_source": "Big_Buck_Bunny_720_10s_1MB.mp4",
  "zak": ""
}
```

The CMake template puts that file in `bin` by calling `configure_file` with `COPYONLY`. It brings over the SDK DLLs separately, through a `POST_BUILD` `add_custom_command` that runs `${CMAKE_COMMAND} -E copy_directory` from `SDK/x64/bin` to `$<TARGET_FILE_DIR:YourApp>`.

At run time the sample `LoadConfig()` function, which includes `<fstream>` and `<json/json.h>`, opens the file as a `std::ifstream` named `f` and streams it into a `Json::Value` named `config`:

```cpp
f >> config;

std::string jwt = config["sdk_jwt"].asString();
std::string meetingNum = config["meeting_number"].asString();
std::string passcode = config["passcode"].asString();

sdk_jwt = std::wstring(jwt.begin(), jwt.end());
meeting_number = std::stoull(meetingNum);
```

The JWT becomes a `std::wstring` for the SDK, and the string `"1234567890"` passes through `std::stoull`. If the file cannot be opened, the function prints "config.json not found"; a caught exception produces "Error parsing config.json: " followed by the exception's message.